At a payments company, the PMs, marketers and account executives each keep their own competitor spreadsheet. In one meeting, sales called a feature a weakness while marketing listed it as a strength, and the hour went to arguing over definitions.

Sharing a customized skill in Claude Cowork gives them common ground. The director of product has already edited `/competitive-brief`, the Product Management plugin skill that creates competitive analysis briefs, with her own feedback. Her version now carries three things: the competitor set, the matrix taxonomy (how the comparison grid is categorized) and the scoring language. When she shares that customized `/competitive-brief` with her teammates, PMs, marketers and sellers all read the market against the same grid, and the "where are we exposed" conversation starts from one source of truth.